A recording bot at a recruiting agency keeps arriving before the recruiter it acts for, and the join fails. Marcus, the developer on call, needs to tell that failure apart from others so he retries only when waiting will help.

His bot uses an OBF (On-Behalf-Of) token, which ties it to a user who must be present in the meeting. The Zoom plugin's Meeting SDK bot authentication guide, in Anthropic's knowledge-work-plugins repository, dates Zoom Meeting SDK v6.6.10, with its OBF-specific error codes, to November 2025. On v6.6.10 and later, a bot that joins too early receives `MEETING_FAIL_AUTHORIZED_USER_NOT_INMEETING`. Inside the catch block of its retry loop, the guide's example checks for that code:

```javascript
if (error.code === 'MEETING_FAIL_AUTHORIZED_USER_NOT_INMEETING') {
  console.log(`User not in meeting yet. Retry ${i + 1}/${maxRetries}`);
  await sleep(3000); // Wait 3 seconds
} else {
  throw error; // Different error, don't retry
}
```

The example defaults `maxRetries` to 5.